Every request from a greeting-card slogan generator started failing with a 400 error on the day it moved to Claude API version `2026-10-21`. The app has a "wildness" slider that sets `temperature`. Suspecting a quirk of one model, the developer begins trying other Claude models one after another.

No model swap will help. Version `2026-10-21` removed the `temperature`, `top_p` and `top_k` request parameters from the Messages API, and the removal applied to every model. Under that version, a request containing even one of the three returns a 400 error whichever Claude model it calls. Rewiring the slider to `top_p` or `top_k` would fail in the same way.

The fix is to stop sending all three parameters, including any default value that the request builder inserts when the slider is left untouched.